The `"adaptive"` thinking type is the destination when a Claude Messages API request leaves extended thinking, which is deprecated. Three edits complete the move: take out `budget_tokens`, replace `"enabled"` with `"adaptive"`, and choose an effort level.

```python
# Before
thinking={"type": "enabled", "budget_tokens": 10000}

# After
thinking={"type": "adaptive"}
```

The snippet covers the first two edits, and effort is set separately. Some behavior changes after the migration, and the target model has to be one that accepts adaptive thinking.